**A coworker told me that whatever we type into Claude Enterprise gets fed back into training the next Claude model unless an admin opts out. Is that how it works?**

Your coworker has the default backwards. In Claude Enterprise, your organization's data is not used to train Claude models by default. "No model training" is listed among the plan's security and compliance features, next to data retention under your own policy and role-based access. If you want to review the security details yourself, they are available at the Anthropic Trust Center and in the Enterprise Plan Overview.